**Support emails asking "what do I type here?"**

Since launching her shipping-rates service for Claude, Noor has received the same questions daily from shop owners who are stuck while adding it: which name goes in the header, and where does the key come from? Her setup guide lists only the server URL.

Her service is a remote MCP server that uses a static credential, an API key or bearer token that Claude sends in a request header on every call. The person who adds the custom connector enters it once, and on Team and Enterprise plans that person is an Owner. A developer whose server works this way should document two things for them: the header name, and where they get the key.

Noor adds both to her guide:

```text
Header name: x-api-key
Key: copy it from your shipping-rates account page
```